An ad with no minimum age in its targeting metadata is assumed to reach all ages, so alcohol, gambling, weight loss and financial services ads in that state are rejected whatever the creative contains. That default sits in a policy whose clauses look at campaign context as well as at what the creative shows or says. Region (New Jersey), channel (email) and account type (self-serve) matter, and so do text, logos and the people depicted. The document is Northwind Media Network's sample ad creative policy in the content moderation example of Anthropic's claude-cookbooks repository.